Update User is the endpoint in the Claude platform's beta organization Users API that updates a member's organization role. It is a `POST` request, and the member is identified by the `user_id` in the path. Get User and Remove User share that path but use `GET` and `DELETE`.

```
POST /v1/organizations/users/{user_id}
```